**Deciding who can see a new Claude project**

If a project should be usable by the whole organization, the option to pick at creation is "Share with your broader organization," which works where administrators have enabled it. When access should stop at the creator and the people the creator invites, the right pick is "Keep it private." Claude presents these two visibility settings during project creation to users on Team and Enterprise plans.